Field technicians use their phones to confirm repair jobs through Claude. They complain that the Accept and Decline buttons are too small to hit, and that the job details run off the right edge so they have to drag sideways. The developer, Kwame, only ever tested on a laptop.

His interface is an inline card in an MCP App, meaning a compact interactive component embedded directly in the Claude conversation. On mobile, inline cards render full-width within the conversation. Anthropic's design guidelines ask that every tap target be at least 44pt, and that content adapt to narrower viewports without horizontal scrolling. Kwame should enlarge both buttons to 44pt or more and rework the job details so they fit the phone's width, for example by stacking the fields vertically.